"Can the safety data from our Claude workspace land somewhere we already own?" asks the operations lead at a company that makes museum audio guides. Her team runs everything else from its own cloud account and would like this data to sit there too.

The fit is customer-owned storage, a feature of Enterprise Frontier Safeguards (EFS). It keeps a workspace's Sealed Safety Data in a bucket inside the customer's cloud account. The team creates the bucket, connects it in the Claude Console, and confirms that Sealed Safety Data arrives in it.

She should note two conditions in her plan. EFS is in beta. Its availability also falls under her company's agreement with Anthropic, such as the Internal use only terms, the Commercial Terms of Service, and the Service Specific Terms.